### Token in a header: which Claude Tag credential, and how to format it

*My vendor's docs say to send `Authorization: Bearer <token>`. How do I express that for a Claude Tag Bundle? I copy tokens from a terminal, if that matters.*

Use a `bearer` credential. Its `headers` list holds objects with a required `name` and a required, secret `value`:

```json
{
  "type": "bearer",
  "headers": [{"name": "Authorization", "value": "Bearer YOUR_TOKEN"}]
}
```

Write `value` out in full, scheme included. Copying does matter, because the value can't begin or end with a space, so trim what you paste. Claude Tag adds these headers to Claude's request and replaces any header of the same name that was already there. This feature belongs to the Claude Tag API beta for Claude Enterprise organizations.